A chess-coaching app analyzes a game on Claude Fable 5.1, passes a rules question to an older Claude model, then returns to Fable 5.1. At the handoff the app discards the thinking blocks and saves the trimmed transcript as the new history. Back on Fable 5.1, the earlier analysis is missing.

It is gone permanently. Stripping thinking blocks at a switch, or rebuilding the history from what each model was shown, means the reasoning is not there when the conversation returns to the model that produced it. `prefix_diff.py`, the preserved-thinking migration script that compares request pairs, shows the blocks as removed, with the pattern `predecessor_missing` if they were taken from the middle.

The fix is to stop stripping. Store one complete history and send it to both models, because the Claude API already leaves out blocks that the current model cannot read.